**Q: My MCP tool asks the user for input midway through a call. If sessions disappear, how does the reply get matched to the right tool call? Do I need a state handle for that?**

That case falls to a different proposal. SEP-2567, the Model Context Protocol (MCP) proposal created on 2026-03-11 that removes sessions, explains that when a tool call triggered an `elicitation/create` or `sampling/createMessage` round-trip, the server had to correlate the eventual response with the original in-flight tool call, and that state lived implicitly in the session. SEP-2322, Multi Round-Trip Requests, resolves this by carrying the correlation state explicitly through the request/response cycle. SEP-2567 therefore treats it as already addressed. Consult the current MCP specification for authoritative requirements.